**Q: Has Anthropic published any accuracy numbers for its prompt improver, and how were they measured?**

It has. On October 14, 2024, Anthropic reported that the prompt improver, the Anthropic Console tool that has Claude refine existing prompts, increased accuracy by 30% on a multilabel classification test. The model tested was Claude 3 Haiku, and the comparison was against the original prompt. In the test, the model was given 500 Wikipedia articles and titles, and it had to match article titles to a sentence pulled at random from an article. The 30% figure comes from Anthropic's own testing and describes Claude 3 Haiku on that one title-matching task.